A genealogy app that summarizes old family letters sends every request to Claude twice: once to read the response headers, and once more to get an object whose text it can display. The developer suspects that one call ought to be enough.

One call is enough with the Anthropic C# SDK. The `WithRawResponse` prefix exposes headers, status code and raw body, and for a non-streaming call the returned object can still become a typed result. Awaiting `response.Deserialize()` yields a `Message`, from the `Anthropic.Models.Messages` namespace.

```csharp
using System;
using Anthropic;
using Anthropic.Models.Messages;

AnthropicClient client = new();

MessageCreateParams parameters = new()
{
    MaxTokens = 1024,
    Messages = [new UserMessageParam { Content = "Summarize this letter: Dear Anna, the harvest is in." }],
    Model = Model.ClaudeOpus5_6,
};

var response = await client.WithRawResponse.Messages.Create(parameters);
var headers = response.Headers;
Message deserialized = await response.Deserialize();
Console.WriteLine(deserialized);
```

`Deserialize()` is the route for non-streaming responses. A streaming response is deserialized with `Enumerate()` instead.